A new account executive has two requests for Claude Cowork this morning. He wants to know what a sales acronym means, and he wants a proposal built on his company's template for a particular customer. He isn't sure whether either one calls for installing something first.

Anthropic's Claude Cowork product guide draws the line at organizational context. Plugins, which are installable toolkits for a role or workflow, are worthwhile when a request depends on the organization's specific context: its pipeline, playbooks, templates, or customers. The proposal relies on a company template and a customer, so it fits that description.

The acronym question does not. For one-off questions or general knowledge, the guide advises skipping the plugin and just asking. Its examples are "what's MEDDIC?" and "draft a cold email".